Amara studies a rare cell population and suspects it is plentiful in one technology's data and nearly absent from another's. She wants to check this before integrating. The sysVI batch-correction reference in the scvi-tools skill (bio-research plugin, anthropics/knowledge-work-plugins) detects unbalanced cell types with a pandas cross-tabulation of system against cell type, where a system is the technology or study a cell came from.

```python
import pandas as pd

ct_dist = pd.crosstab(adata.obs["system"], adata.obs["cell_type"], normalize="index")
print(ct_dist)
```

The table shows the cell type distribution per system, so Amara can compare the technologies directly. If the distribution is very unbalanced, the reference suggests two options. One is subsampling to balance it. The other is using scANVI with labels to preserve rare cell types, which is the option that speaks to her concern about losing the rare population.